**Our scripts already manage tunnels through the Admin API at `/v1/organizations/tunnels`. I assume those endpoints still work now that there's a separate Tunnels API?**

They do, for now. Anthropic's Tunnels API, served under `/v1/tunnels`, supersedes the Admin API endpoints at `/v1/organizations/tunnels`, but the older endpoints remain available during a migration window. Your existing scripts can keep running while you move them over to the new paths. Keep in mind that the replacement is itself in research preview: calls to `/v1/tunnels` need the `anthropic-beta: mcp-tunnels-2026-06-22` header, and the Tunnels API may change without a deprecation period.